The outbound connection is the protection layer of a Claude Enterprise MCP tunnel that the tunnel client establishes. It is a TLS connection authenticated with a connect token. On the second of a request's three hops, the one between Anthropic and your proxy, the request crosses Anthropic's content delivery network (CDN) and arrives at the proxy by way of this connection. The token check keeps clients that lack a valid token from receiving your tunnel's requests, although someone who steals a connect token can divert them.